Admins of a genealogy app pick a model from a dropdown before an agent compiles a family-history booklet and revises it against a checklist. The developer wants the dropdown to offer only models that work with that revise-until-done flow.

The flow is an outcome in Claude Managed Agents (beta), in which a grader scores the agent's work against a rubric. These models are supported:

- **Fable:** `claude-fable-5-2`, `claude-fable-5-1`, `claude-fable-5`
- **Mythos:** `claude-mythos-5-2`, `claude-mythos-5-1`, `claude-mythos-5`, `claude-mythos-preview`
- **Opus:** `claude-opus-5-6`, `claude-opus-5-5`, `claude-opus-5`, `claude-opus-4-8`, `claude-opus-4-7`, `claude-opus-4-6`, `claude-opus-4-5-20251101`
- **Sonnet:** `claude-sonnet-5-6`, `claude-sonnet-5-5`, `claude-sonnet-5`, `claude-sonnet-4-6`
- **Haiku:** `claude-haiku-5-5`, `claude-haiku-4-5-20251001`

Two IDs carry date suffixes, `claude-opus-4-5-20251101` and `claude-haiku-4-5-20251001`, and belong in the allowlist exactly as written. The developer groups the dropdown by these five families and sends `user.define_outcome` only to sessions whose agent uses one of the 20 listed IDs.